**Does Zoom's AI assistant run only on Claude, or is it a mix of models?**

It is a mix. Zoom, which describes itself as an AI-first work platform, powers its assistant, Zoom AI Companion, with Anthropic's Claude together with other third-party models. The company calls this its "federated approach", and Claude is one of the models in it. Anthropic's case study on Zoom, filed under the Claude Platform, describes AI Companion as "powered by Anthropic's Claude and other third party models". The features it credits Claude with helping include meeting summaries, next steps, Zoom Docs and meeting preparation.